**FileMetadata in the Claude API**

FileMetadata is the object that describes one file in the `data` array returned by the Claude API's List Files endpoint, `GET /v1/files`. Its fields are:

- `type`: always `"file"`.
- `id`: the unique object identifier.
- `created_at`: an RFC 3339 datetime string for when the file was created.
- `filename`: the original filename of the uploaded file, 1 to 500 characters.
- `mime_type`: the file's MIME type, 1 to 255 characters.
- `size_bytes`: the size in bytes, minimum 0.
- `downloadable` and `expires_at`: both optional.